Too many tokens in a model's context window can result in degraded performance, according to Anthropic, which treats a lean and focused context as extremely important. Design guidance packed into a system prompt works against that goal, since unrelated jobs such as writing emails, analyzing data or debugging Python would all carry it. This is the reasoning by which Anthropic's November 12, 2025 article "Improving frontend design through Skills" advises against the system prompt as the home for frontend guidance.